To avoid retrieving the whole TRES ledger when looking for an invoice's or bill's payment, the search is narrowed on the server by network, date, asset, fiat value and, optionally, direction. A set that remains large prompts a request to the user for a tighter date or an amount refinement before anything is shown. In the `tres-invoice-bill-matching` skill of the TRES Finance plugin for Claude Code, the `transaction` filters are `platform`, `timestamp_Gte`/`timestamp_Lte`, `children_Asset_Identifier_In` (for example the USDC contract from a bill's `configuredAsset.identifier`), `children_FiatValue_Between` and `children_BalanceFactor`, which is `1` for invoice inflows and `-1` for bill outflows.